**Cloud-by-cloud comparison: linking an account to an Anthropic organization**

Linking starts the same way for every cloud. In the Verification Portal, open https://portal.anthropic.com/linked-accounts, click **Link account**, select the cloud, enter an ID and click **Next**. The details differ from there.

| | AWS | Google Cloud | Microsoft Azure |
|---|---|---|---|
| What is linked | An account | A project | A subscription |
| What you enter | The 12-digit account ID, then an answer to **Which kind of AWS account is this?** | The project ID, not the project number | The subscription ID and the directory (tenant) ID |
| Cloud admin needed | Account admin | Project owner | Directory admin and subscription owner |

Azure carries a precondition of its own. The subscription must already have a Claude model deployed in Microsoft Foundry.

Two situations bypass this flow entirely, one on Azure and one on AWS.

**Azure, when serving customers through Foundry.** If your own customers use Claude through your product on Claude in Microsoft Foundry, leave the subscription alone in the portal. Your Anthropic account team links your Foundry organization in its place.

**AWS, for certain features on Amazon Bedrock.** A link meant to obtain Enterprise Frontier Safeguards (EFS) or zero data retention (ZDR) on Amazon Bedrock begins from AWS. EFS has its own procedure, and so does ZDR for your end customers. When the ZDR is for your company's own use, your account team tells you how to start.